Topaz upscale (`topaz-video-upscale`) should not serve as a substitute for generating video at 1080p in the first place, warns the QuickDesign skill in the claude-plugins-community repository. Its stated reason is a comparison of two routes: Seedance R2V (reference-to-video) run directly at 1080p produces a cleaner master than generating at 720p and then applying Topaz upscale. The skill qualifies this claim with the words "in most cases."